**Q: How does the Claude in Office Python bootstrap server work out which groups a user belongs to, and what if our tenant doesn't supply that?**

The reference server in anthropics/financial-services reads group membership from the `groups` claim in the caller's Entra ID token, the same token it validates when `/bootstrap` is called. If your tenant doesn't emit that claim, swap the `groups = ...` line in `app.py` for a lookup against your organization's internal directory. That swap is the README's exception to its guidance that `app.py` should not need edits. Entra tokens do not include `groups` by default, and the claim can be enabled for your app under App registration → Token configuration → Add groups claim.